Marisa maintains an open-source parser and signs every commit with her GPG key. Commits go through in her own terminal, but when she asks Claude Code to commit a fix, Git stops with:

```
gpg: signing failed: No secret key
```

She has Bash sandboxing turned on in Claude Code. With that feature, Claude's shell commands run in a sandbox that limits where they can write and which hosts they can reach. The sandbox hides the `~/.gnupg` folder by default, and that's why GPG-signed commits can fail with this message.

The fix is to make the commit outside the sandbox. Marisa has two ways to do it. She can run `git commit` in her own terminal, or she can approve an unsandboxed retry if Claude offers one.